Env files, Dockerfiles, deployment manifests and AWS profile config are worth reading before any Bedrock code is edited for the `anthropic` Python SDK 1.x. They show whether a region already reaches the process from outside the Python source. Where it does, the existing client code keeps working as written. Where nothing supplies one, set `AWS_REGION` or add the argument below. This review covers all `AsyncAnthropicBedrock()` and `AnthropicBedrock()` calls lacking `aws_region=`, which fail with `ValueError` when regionless.

```python
client = AsyncAnthropicBedrock(aws_region=region)
```